`ant auth login --profile other-ws` is the fix when a profile in the Claude Platform `ant` CLI keeps showing the previous workspace's resources after this edit:

```bash
ant profile set workspace_id wrkspc_01... --profile other-ws
```

The edit saved the new workspace in the config of the profile, a named sign-in, but the credentials it already held were not rebound. Signing in again issues a token for the new workspace. That sign-in names a profile, so `other-ws` becomes the active one, and `ant auth status` confirms which profile and workspace are in effect.